Twenty steps into a run, a mobile app testing agent has become sluggish. It adds a base64-encoded screenshot at every step, and the developer's logs show request bodies swelling from one call to the next.

The cause is how multi-turn conversations and agentic workflows work on the Claude API: each request resends the full conversation history. A base64 image puts its complete bytes in the payload on every turn, so step twenty carries all the earlier screenshots again. Request size and latency can rise significantly as the conversation grows.

The fix is to upload each screenshot to the Files API and place only the returned `file_id` in the history, as `{"type": "image", "source": {"type": "file", "file_id": file_upload.id}}`, where `file_upload` is the upload's result. Payloads then stay small however many images accumulate. Amazon Bedrock and Claude Models on Google Cloud (Google managed) accept only base64 sources, so this option is unavailable there.